A restrictive covenant's enforceability may turn on an income threshold, on notice, consideration or garden-leave requirements, or on a carve-out for an industry like healthcare or broadcasting. Reasonableness tests for duration and geographic scope also matter, as does whether choice-of-law and choice-of-forum provisions hold for out-of-state covenants. These items form the research checklist, to be backed by primary sources verified as current, in the covenant step of the `hiring-review` skill from the employment-legal plugin in Anthropic's claude-for-legal repository.